"Conflation" describes the main way that the code around the model call goes wrong in a Claude API eval. It occurs whenever a non-model artifact is placed in the same column as genuine model results. Examples of such artifacts are an infra error, a truncated response, a broken tool and a retry delay. Once they share a column, the eval assigns to the model behavior that actually belongs to the plumbing.